**Q: Where do I get Claude's Pitch builder and KYC screener agents?**

They are in the financial services marketplace. Pitch builder and KYC screener belong to a set of ten ready-to-run agent templates for financial services that Anthropic announced on May 5, 2026, and Anthropic points firms to the financial services marketplace to find them. Month-end closer, which is for closing the books at month-end, is in the same set. Every one of the ten templates is offered as a plugin for Claude Cowork and Claude Code on all paid plans, and as a Claude Managed Agents cookbook for running it programmatically.